**Bare tool names in policy entries (TypeScript Agent SDK)**

A tool defined as `delete_record` on an in-process server called `records` reaches the `canUseTool` callback as `mcp__records__delete_record`, but a permission policy refers to it by the short form given to `tool()`:

```typescript
{ name: "delete_record", permission_policy: "always_ask" as const }
```

That object is an `McpServerToolPolicy`. Besides the required string `name`, it accepts an optional `permission_policy` (`"always_allow"`, `"always_ask"` or `"always_deny"`) and an optional `org_max_permission` (`"allow"`, `"ask"` or `"blocked"`). Policy lists work from Agent SDK v0.3.301 paired with Claude Code v2.1.301 onward.